**Rule of thumb for `user.message` versus `user.define_outcome` when starting a Claude Managed Agents session?**

Look at what the session's job is. If it exists to produce one deliverable, such as an artifact, a report, a PR or a dataset, begin with `user.define_outcome`. That event supplies a task and a rubric, and the harness then iterates, grades and revises toward it. If the session is a conversation, or the agent serves a stream of questions or requests (Q&A, support, a solver), begin with plain `user.message`. One more case also takes `user.message`: a session whose work is changing records in outside systems, such as closing tickets, and that produces no artifact.